The outbox mock in Anthropic's launch-your-agent Claude Code skill stands in for a connector that can't be wired yet. The agent, built on Claude Managed Agents, writes every action it would have taken as a JSON file at this path:

```
/mnt/session/outputs/outbox/<seq>-<action>.json
```

Each file uses the same payload shape that the real call would take. The founder can then read the outbox like a queue of "what it would have done."